Bridge inspectors dictate findings to a report-writing agent on Claude Mythos 5. The agent already gains tools and new instructions partway through a job without losing its cache, so the developer assumes that dialing reasoning depth up for the structural summary will work the same way.

Availability of these Claude API forms differs. Claude Mythos 5, Claude Fable 5 and Claude Opus 4.8 support mid-conversation system messages and the beta `tool_addition` / `tool_removal` blocks. They are not listed for the cache-preserving effort message behind `mid-conversation-output-config-2026-07-01`:

```json
{"role": "system", "content": [], "output_config": {"effort": ...}}
```

That message is listed for Claude Opus 5, 5.5 and 5.6, Sonnet 5.5 and 5.6, Fable 5.1 and 5.2, Mythos 5.1 and 5.2, and Haiku 5.5 (thinking on only). Staying on Mythos 5 means pinning one effort level, since a top-level change invalidates the messages cache.